**I'm new to this API. What order do Claude Academy enrollments come back in, and can I flip it to oldest first?**

By default, the List Academy Enrollments endpoint (Claude Enterprise organizations only) returns the newest enrollments first. Two optional query parameters control this. `order_by` picks the timestamp field, either `created_at` (the default) or `updated_at`. `order` picks the direction, either `asc` or `desc`, and `desc` is the default.

To get the oldest first, set `order=asc`:

```bash
curl "https://api.anthropic.com/v1/organizations/academy/enrollments?order_by=created_at&order=asc" \
    -H 'anthropic-version: 2026-10-21' \
    -H "Authorization: Bearer $ANTHROPIC_API_KEY"
```

Ties have a defined order too: enrollments that share the same timestamp are sorted by `id`.